The way you distribute a Claude Code skill (a `SKILL.md` file of instructions for Claude) depends on who should get it. To ship skills along with a project's code, put `.claude/skills/` under version control; these are project skills. To package skills for distribution with other extensions, add a directory named `skills/` to a plugin. To roll skills out to everyone in an organization, deploy them with managed settings, which is the managed scope.